A construction company opens a new Slack channel for every building site, and Farid automates setting Claude up in each one. He has values for some settings and none for others, and he wonders what happens to the ones he skips.

The settings in a request that sets up a Slack channel are described in the beta Claude Tag API by `BetaClaudeTagSettingsCreate`. A setting left out of that object is not set. A setting sent as null is cleared. In the settings below, `model` is cleared and every omitted setting, such as `environment_id`, is not set:

```json
{"model": null}
```

Farid can include only the settings that a site's channel needs and omit the others from the setup request.